**Q: My Claude Code hook's `terminalSequence` notification works when I'm chatting normally but never fires with `claude -p`. When does this field actually work?**

Claude Code writes a `terminalSequence`, the escape sequence a hook returns in its JSON output, only in an interactive session and only while its interface is open. In non-interactive mode with the `-p` flag and in the Agent SDK, the field is ignored, which explains what you're seeing.

The hook also can't run in the background, so leave `async` and `asyncRewake` off. Within those limits the field reaches further than some others. Claude Code writes the sequence itself when it processes your hook's output, so it works even on events that discard `systemMessage` and `continue`, such as `Notification` and `StopFailure`.